The `/corporate-legal:tabular-review` command, from the `corporate-legal` plugin in Anthropic's `claude-for-legal` repository, has two options that control where its column schema comes from. `--schema <path>` uses an existing schema file instead of building a new one, which is useful for re-runs and incremental additions. `--template <name>` starts from a template in `references/`, and the template currently available is `ma-diligence`.

```
/corporate-legal:tabular-review --schema .review-schema.yaml --docs ./vdr/02-Contracts/
```